`POST /v1/messages/batches` is the endpoint of the Message Batches API, part of the Claude API. It takes on large volumes of Messages requests, meaning the requests that send messages to Claude, and it processes them asynchronously. Work submitted this way comes with a 50 percent cost reduction.

```http
POST /v1/messages/batches
```